Omar, a support engineer, is reproducing a customer's bug in the MCP Inspector. He let the Inspector detect the protocol version, the connection succeeded, and now he can't tell whether he ended up on the older or the newer protocol. He has been reading raw messages to guess.

The Inspector displays the answer. It calls this the protocol era: legacy means MCP before the 2026-07-28 revision of the Model Context Protocol, and modern means as of that revision. Once connected, the Inspector shows the negotiated era in two places. One is a badge on the Messages header of the **Protocol** tab, and the other is **Connection Info**.

This matters for Omar's `auto` setting, which probes `server/discover` first and falls back to `initialize` on any non-modern outcome. Checking the badge tells him which era the connection actually uses.